**Telling a summary response apart from a normal reply**

*All my Claude API responses go through one handler that hunts for reply text and shows it to the user. What should it expect when the request asked for compaction?*

It should expect no reply text at all. For on-demand compaction (beta header `compact-2026-09-04`), a request with `"compaction": {"type": "summarize"}` yields a response whose `content` holds exactly one item, the `compaction` block with the summary. Neither a reply nor any thinking accompanies it. The marker to branch on is `stop_reason`, which is `"compaction"`. With the Python SDK, where `response` is the result of `client.beta.messages.create`:

```python
if response.stop_reason == "compaction":
    block = response.content[0]  # the only block
```

Route that case to the code that updates your history, and skip the display step.